Accenture's Center for Advanced AI was building infrastructure based on Model Context Protocol (MCP), according to Anthropic's 2026 State of AI Agents report. The work aimed to enable stateful, resilient AI communication, with features like resumability, redelivery and direct LLM (large language model) sampling. Its stated goal was agents that work seamlessly across platforms while preserving progress and context.